**If I add a git remote partway through a session, does auto mode treat it like the rest of my repo? It's in my git config now, after all.**

No. The Claude Code auto mode classifier, the model that reviews actions instead of prompting you, trusts two things by default: your working directory, and the remotes that were already configured for it at the moment the session started.

A remote created mid-session with `git remote add` isn't trusted, and neither is an existing remote repointed mid-session with `git remote set-url`. Everything beyond the working directory and those original remotes counts as external until you configure trusted infrastructure.